Can an organization you already run with Anthropic be switched over to AWS-based access as it stands? It can't, since no in-place conversion is offered for existing organizations, such as one on the first-party Claude API. Each AWS Console sign-up yields a fresh Anthropic organization linked to the AWS account, and even a Claude Enterprise organization bought through AWS Marketplace remains separate from it. This is how sign-up works on Claude Platform on AWS.